# Console or API: why two Managed Agents credentials with the same key behave differently

Claude Managed Agents lets you create an `environment_variable` vault credential in the Console or through the API (`client.beta.vaults.credentials.create(...)` in the SDK's beta namespace). Either way, the sandbox sees an opaque placeholder that is replaced with the secret as a request leaves. The two routes start from different values of `injection_location`, the setting that determines whether replacement happens in headers, in the body or in both.

| How the credential is created | `header` | `body` |
|---|---|---|
| Console, default form | enabled | disabled |
| API, `injection_location` omitted | enabled | enabled |
| API, `{"header": true}` | enabled | disabled |
| API, `{"body": true}` | disabled | enabled |

The last two rows follow from one create-time rule: when the object is supplied, every field left out of it becomes `false`.

For most services the header-only rows are the better match, because most services take an API key from a request header. Header-only is also the narrower choice. Bodies are frequently built from content the agent is handling, which makes them the wider exposure surface. An API script that omits the field therefore gets the broader configuration, and adding `{"header": true}` brings it in line with the Console default.

The Console default causes trouble when an API reads its key from a form or JSON field. The placeholder then arrives as literal text, and the error you see is the service's own authentication failure. Tick body injection in the Console form, or `POST` the credential with `{"injection_location": {"body": true}}`.